An organization that wants Claude Code cloud sessions to execute on infrastructure it controls routes them to a self-hosted environment. Even then, part of the data continues to go to Anthropic, so the arrangement is not fully contained. Without that routing, the default applies: shell commands and file edits for a cloud session take place inside virtual machines that Anthropic manages.